**A request to "just update the old model"**

A user who tells the `rfq-to-quote` skill to "just update the old model" is meant to get a one-line refusal, followed by a save to a new document. The rule in this Claude for Manufacturing skill is that a prior part's model must never be overwritten, saved or edited in place. The estimate records both documents: the new one goes in `document_ref`, and the earlier model, with its version, goes in `base_model_ref`. Estimates made this way come from Path B, which adapts a different part's model, and they carry `origin: adapted_from_prior`.